Priya, an equity research associate, has a company's quarterly earnings deck and keeps retyping chart values into a chat window to ask questions about them. With PDF support in the Claude API she can send the whole multi-page deck, and Claude processes both its text and its visual elements. In the Anthropic Python SDK, she reads the file in binary mode, base64-encodes it, and places a `document` block before a `text` block in one user message. This example uses `claude-sonnet-5-5`:

```python
import base64
from anthropic import Anthropic

client = Anthropic()
with open("./earnings_deck.pdf", "rb") as pdf_file:
    base64_string = base64.b64encode(pdf_file.read()).decode("utf-8")

question = "What was y/y revenue growth for fiscal year 2023?"
content = [
    {
        "type": "document",
        "source": {"type": "base64", "media_type": "application/pdf", "data": base64_string},
    },
    {"type": "text", "text": question},
]
response = client.messages.create(
    model="claude-sonnet-5-5",
    max_tokens=8192,
    messages=[{"role": "user", "content": content}],
)
print("".join(block.text for block in response.content if block.type == "text"))
```